**Inspecting a CMEK key's access from the command line**

To see what access your key actually grants Anthropic, ask the cloud provider that holds the customer-managed encryption key (CMEK). With Google Cloud KMS, you supply the key name, project, location and key ring:

```bash
gcloud kms keys get-iam-policy <your-key-name> \
  --project=<your-project-id> \
  --location=<region> \
  --keyring=<your-keyring-name>
```

With AWS KMS, you supply the region and key ARN, and the policy name is `default`:

```bash
aws kms get-key-policy \
  --region <REGION> \
  --key-id <KEY_ARN> \
  --policy-name default
```

So `get-iam-policy` checks the Google Cloud grant, and `get-key-policy` prints the AWS key policy.